# Troubleshooting: `AADSTS53003` on Macs using the local Microsoft 365 connector

**Applies to:** Claude Desktop on 3P on macOS, with the built-in local Microsoft 365 connector, the `microsoftAuthBroker` key at its default of `auto`, and a tenant that requires a compliant device.

**Symptom.** Sign-in opened in the system browser, and the connector's tool calls now fail with `AADSTS53003`.

**Cause.** The connector normally signs in through the OS identity broker, whose tokens carry the device identity. Under `auto`, an unrecoverable broker error sends it to the browser, and it remains on the browser flow for as long as Claude Desktop keeps running. A browser that does not itself carry the device identity yields tokens that the compliant-device policy refuses. On macOS the switch also happens when the broker rejects the app's sign-in request.

**Confirm.** Search the connector's log file for this event name:

```
local_auth_broker_fallback
```

Its presence shows that a fallback took place. A user who cancels the broker dialog does not cause one.

**Fix.**

1. Open the local-mode app registration in Microsoft Entra and check that it has the broker redirect URI for macOS, and one for every other operating system you deploy to. A missing URI is one of the two most frequent causes on a Mac.
2. Check that the Mac has its Extensible SSO configuration profile, since a missing profile is the other frequent cause, and that it meets the remaining broker requirements.
3. If the registration lists `msauth.com.anthropic.claudefordesktop.helper://auth`, delete that entry. Claude Desktop does not use it.
4. Restart Claude Desktop. Until then the connector stays on browser sign-in even though the underlying problem is corrected.